An event loop over a Claude Managed Agents (beta) session can exit for a good reason or a bad one, and C# code has to tell them apart. The good exits are a terminated session and a session that went idle without needing anything from the client. In SDK types, these are `BetaManagedAgentsSessionStatusTerminatedEvent` and a `BetaManagedAgentsSessionStatusIdleEvent` with any stop reason except `BetaManagedAgentsSessionRequiresAction`. The bad exit is a stream that runs dry first. Set a `done` boolean on the good exits, check it after the loop, and reconnect when it is false, without sending the user message again.

```csharp
if (!done) throw new IOException("The stream ended before the turn did; reconnect.");
```